Picture an endpoint that has just been told a session run started in a self-hosted Claude Managed Agents environment. Its first job is to check the delivery, which `client.beta.webhooks.unwrap()` does. Next it acknowledges the delivery without waiting for any agent work to finish. A background task does the rest: the work poller claims queued items until none remain, and `handle_item()` services each one. This order of verify, acknowledge, drain in the background and handle each item is webhook-driven wake, the alternative to an always-on polling worker.